**New to OpenID Connect here. My app lets people sign in with Claude and refreshes their tokens. How do I keep track of whether their email is still verified?**

Keep your own record, because an ID token from a refresh has no `email_verified` claim. In the beta for signing in with Claude, that claim appears only on a sign-in's ID token, needs the `email` scope, and is either `true` or absent.

At each sign-in to your app, store two things: the email address, and whether the ID token included `email_verified`. After a refresh with the `email` scope, compare the new ID token's address with the stored one. If the address is the same, treat it as you did at sign-in. If it differs, treat the new address as unverified.